**`ThreadCreateParams` and its required `Messages` property (C#)**

`ThreadCreateParams` holds the settings passed to `client.Beta.Messages.Thread`, which builds the message thread helper in the C# `Anthropic` package, release 13.2.0 or later. A message thread is a beta feature of the Claude Messages API that stores a conversation on the server briefly, so later requests carry only new messages. `Messages` is a required property, so it is set even when empty. `Thread` is an extension method that lives in `Anthropic.Helpers.Beta`, and every turn is an awaited `Send` call.

```csharp
var thread = client.Beta.Messages.Thread(new ThreadCreateParams { ..., Messages = [] });
await thread.Send(...);
```